Lena, a consultant, uses the same git-sourced Claude Code plugin in three client projects. She updated Claude Code, the marketplace and the plugin to clear a version shown as `unknown`, but `claude plugin list` still prints `unknown` in some of the plugin's blocks.

The cause can be how the update command works. `claude plugin update` changes only one scope's block per run, and each block in the list names its scope on a `Scope:` line. At project or local scope, the command has to run from the folder of each project that uses the plugin.

For each block that still shows `unknown`, Lena reruns the update with that block's `Scope:` value. For a project-scope block, she goes to the project's folder and runs:

```shell
claude plugin update formatter@my-marketplace --scope project
```

She replaces `formatter@my-marketplace` with her plugin's `name@marketplace` line and repeats the command in the other project folders.